**I see different wording in my logs for `slack_channel_set_up_settings_conflict`. How many messages does it have, and what's a "place"?**

Three messages share that code in the Claude Tag API, a beta for Claude Enterprise organizations only:

```text
the settings changed while this request ran; read them again and retry
```

```text
the place was removed while this request ran; read it again and retry
```

```text
the channel changed while this request ran
```

In these error messages, "place" means a channel or workspace. All three arrive with status `409` and report that another change overlapped your Slack channel setup request. Since the wording varies, match on `error.details.error_code` in your handler. Whichever message appears, the returned channel ID isn't dependable, and you send the setup request again if it's still needed.